**Q: I allowlisted a host so my agent could read from it. I never gave it a token for that host, so it can't send anything there, correct?**

No. A Claude Managed Agents (beta) cloud environment grants network access per host and does not distinguish between operations. Once a host is allowed, the sandbox can send it uploads, including `git push` and package publishing.

Withholding a token doesn't close that path. The sandbox can use any credential a command supplies, even one that someone planted in text the agent reads. A prompt injection could therefore copy files out of the sandbox through any reachable host. Keep `allowed_hosts` to hosts you operate or trust, and set a permission policy on the `bash` tool if the agent keeps it.